`whiteboard_content:read` is the classic Zoom OAuth scope described as "View and export whiteboard content", and `whiteboard_content:read:admin` is its counterpart for the account's whiteboard content. In the scopes reference of the partner-built Zoom plugin for Claude, the two have identical API lists of five entries: List whiteboards sessions, List whiteboard sessions activities, Download Whiteboards activity file, Get whiteboard export generation status, and Download whiteboard export.